Upgrading a classic claude.ai project leaves two projects behind. The classic one is archived, and a second one, the upgraded project, is created in the new projects experience with an ID of its own. For users of the beta project tag endpoints, this means that an archived classic project might be one that went through an upgrade.